**Removing the "Generated with Claude Code" line from pull requests**

*How do I drop the robot-emoji footer from PR descriptions?*

Set `attribution.pr` to an empty string in any Claude Code settings file (user, project, local or managed):

```json
{
  "attribution": {
    "pr": ""
  }
}
```

`attribution.pr` is a string holding the attribution text that Claude Code adds to pull request descriptions. While it is unset, Claude Code adds `🤖 Generated with [Claude Code](https://claude.com/claude-code)`. An empty value hides that text, and any other string takes its place if your team prefers different wording.

This key covers only the pull request text. The commit trailer is set through `attribution.commit`, and the claude.ai session link from cloud or Remote Control sessions is controlled by `attribution.sessionUrl`.